**Q: What kinds of MCP server can I configure in the Python Agent SDK? Is there one type for all of them?**

Four kinds, and yes. `McpServerConfig` is the union type for MCP (Model Context Protocol) server configurations in the Claude Agent SDK for Python:

```python
McpServerConfig = (
    McpStdioServerConfig | McpSSEServerConfig | McpHttpServerConfig | McpSdkServerConfig
)
```

`McpStdioServerConfig` describes a stdio server and requires a `command`. `McpSSEServerConfig` and `McpHttpServerConfig` each describe a server by its `url`, with `type` set to `"sse"` or `"http"`. `McpSdkServerConfig` covers an in-process server and uses `type` `"sdk"`. The `claudeai-proxy` variant is not a member of this union; it is output-only and appears in configs reported by `get_mcp_status()`.